Two billing rules of fallback credit cover retries that do not receive the discount. First, a retry that the API rejects is not billed. Second, a retry that was served at the normal price is never credited later. Fallback credit is the Claude Platform beta (header `fallback-credit-2026-07-01`) in which a refusal carries a credit token, and a retry on another model redeems it to avoid paying twice to cache the conversation.